`https://bedrock-mantle.{region}.api.aws/anthropic/v1/messages` is the URL pattern for Claude in Amazon Bedrock. Replace `{region}` with an AWS region; for `us-east-1`, the address becomes `https://bedrock-mantle.us-east-1.api.aws/anthropic/v1/messages`. The endpoint serves the Messages API and accepts a request body shaped the same way as on the Claude API, with fields such as `model`, `max_tokens`, and `messages`. When a response is streamed, it uses standard SSE (server-sent events).